Tomás runs a nightly job that copies Claude project activity into his company's data warehouse. Two things puzzle him: asking for today's numbers fails, and Monday's figures look slightly different when he fetches them again on Thursday.

Both are expected from Get Project Usage, the beta Claude API endpoint `GET /v1/organizations/analytics/projects` (Claude Enterprise plan, API key with the `read:analytics` scope, projects in the new projects experience). Data is typically available with a 1-day lag, and the lag varies by query. When a date is too recent, the error names the latest available day, so his job can read that day and request it instead. Figures may also be revised by a few percent over the following days.

He changes the job to request yesterday's date and to fetch recent days again, overwriting the stored rows with the revised values.